Lucia works in growth marketing and has two spreadsheet exports: last quarter's signups and the results of her ads. She usually spends a day on pivot tables and headline rewrites.

Claude Code can work with a data file that she drags into the prompt or @-mentions, which means typing `@` followed by the file path. For the signups:

```text
read @reports/q1-signups.csv, summarize the key patterns, and write the results to an HTML page with charts, then open it in my browser
```

For the ads:

```text
read @ads-performance.csv, find the underperforming headlines, and generate 20 new variations that stay under 90 characters
```

The first prompt names an output format, an HTML page with charts. The second sets a count and a character limit. Lucia either drags in her own files or replaces these paths with @-mentions of them.